**Email Design & Copy - Automations.app: an overview**

Email Design & Copy - Automations.app is a plugin in the Claude marketplace on claude.com. Its listing describes it as "Email design, email copy, and an email writer in one pack." Work begins from a website URL, and a brand kit can be added but is optional. From those inputs the plugin creates subject lines, preheaders (the preview text that accompanies a subject line), calls to action and responsive email HTML.

The listing names a broad audience: creators, agencies, nonprofits and teams in any industry. It gives newsletters, launches, promotions and welcome emails as examples of what can be designed, and adds "and more."

There are two ways to use the output. The plugin can prepare custom HTML for Poptin, or it can serve on its own for standalone design and copy drafts with no Poptin step involved.

Its work is divided among seven skills, each a named capability within the plugin:

1. `design-email`
2. `design-lifecycle-email`
3. `design-promo-email`
4. `edit-email-html`
5. `prepare-poptin-campaign`
6. `qa-email-html`
7. `write-email-copy`

Three of the names begin with `design-`. Of the remaining four, one edits HTML, one reviews it, one handles wording and one packages a campaign for Poptin.